**I'm new to Raindrop. Does the plugin have anything for dashboards, annotations or memory, and what are the tools called?**

All three areas are covered by Raindrop's MCP server, the set of tools that Raindrop lists in the Claude marketplace for use from a coding assistant. The tools named for dashboards are `create_dashboard`, `edit_dashboard` and `annotate_dashboard`. A second annotation tool, `annotate_items`, sits alongside `annotate_dashboard`. For memory there is a pair, `create_memory` and `delete_memory`. Memory is also among the kinds of Raindrop data that the server lets you query directly, together with events, signals, issues and conversations.